Webinar events in the WebSockets event reference of the Zoom plugin, a partner-built Claude plugin in Anthropic's knowledge-work-plugins repository, come to six: `webinar.created`, `webinar.updated`, `webinar.deleted`, `webinar.started`, `webinar.ended` and `webinar.registration_created`. The reference lists the first five by name only and gives a trigger description and a sample payload for the registration event.